**Should I just restart our self-hosted Claude Managed Agents servers to cut off event streams after a credential leak? Any downside?**

Check for a database before you do: a restart erases a server that has no database. The reason to consider restarting anyway is that event streams opened with a leaked key or worker token can stay open until you restart the servers, even after you've revoked and replaced the credential. Streams opened with a single sign-on token behave differently. Such a stream ends a minute after its token expires. So identify which kind of credential leaked and whether your self-hosted Claude Managed Agents servers have a database, and decide on the restart from those two answers.